**Code review: a shell script that inspects a Claude Tag Bundle credential**

The script calls Get Bundle Credential in the Claude API's beta Claude Tag organization API. A Bundle credential is a secret that a Bundle holds for an outside service.

```bash
body=$(curl https://api.anthropic.com/v1/organizations/claude_tag/bundles/$BUNDLE_ID/credentials/$CREDENTIAL_ID \
    -H 'anthropic-version: 2026-10-21' \
    -H 'anthropic-beta: experimental-claude-tag-2026-10-21' \
    -H "Authorization: Bearer $ANTHROPIC_API_KEY")

host=$(echo "$body" | jq -r '.allowed_hosts')
echo "host: $host"
```

**The request is correct.** The URL and both `anthropic-` headers are right, and the API key travels as a bearer token.

**`allowed_hosts` is treated as one string.** In the example response it is an array, `["api.example.com"]`, and so is `path_prefixes`, `["/api/v1/"]`. Iterate over both:

```bash
echo "$body" | jq -r '.allowed_hosts[], .path_prefixes[]'
```

If the script later prints more fields, note their example values. `read_only` is the boolean `false`, `last_used_at` is `null`, and `created_at` and `updated_at` are timestamps such as `"2026-12-09T18:00:00Z"`.

**Failures are never checked.** The script assumes a successful body. This endpoint puts its specific error code at `error.details.error_code`, so read that path first:

```bash
code=$(echo "$body" | jq -r '.error.details.error_code // empty')
```

Print `$code` when it is set. The specific values are `api_key_scope_missing`, `claude_tag_writes_not_enabled`, `compliance_configuration_restricted` and `organization_level_scoped_api_key_required`. Each arrives with status 403, so branching on the status cannot separate them.

**A fallback is missing.** The Claude API's general HTTP errors can come back from this endpoint too. Capture the HTTP status as well, and make the script exit with the status and raw body for any non-200 response that matches none of the four codes.